**The name says "self-hosted", so I assume this plugin is no use to us since we're on Grafana Cloud?**

That assumption is mistaken. The Grafana (self-hosted) plugin for Claude Code works with both self-hosted Grafana and Grafana Cloud instances. Its marketplace listing describes it as being for self-hosted Grafana "or any Grafana with a service-account token". A Grafana Cloud team still has to meet the plugin's requirements, which are Docker and a Grafana service account token. The Grafana MCP server that the plugin uses runs locally in Docker on your computer and connects Claude Code to the live Grafana instance you configure.